The Python job behind a veterinary clinic chain's budget screen crashes on `int("41280.125")` while reading how much Claude a receptionist has used. The developer expected whole numbers. The Spend Limits API for Claude Enterprise delivers every monetary value as a string in minor units of the organization's billing currency, which for USD means cents. With `"currency": "USD"`, an `amount` of `"50000"` is $500.00. The `period_to_date_spend` field uses the same format and may include a fractional part, as in `"31402.5"` or `"41280.125"`. The values should be parsed as decimals and divided by 100 to show dollars:

```python
from decimal import Decimal

limit_dollars = Decimal("50000") / 100      # 500
spent_dollars = Decimal("41280.125") / 100  # 412.80125
```

Switching to `float` would stop the crash, but binary floating-point is to be avoided for large values.